The presence of `git.allowed_push_refs` in the settings file decides whether agents in self-hosted Claude Managed Agents can write to a Git host. Leave it out and access is read-only. Include it and agents can push to the listed branches:

```yaml
git:
  allowed_hostnames:
    - github.com
  allowed_push_refs:
    - refs/heads/agent/
```

That permission includes force pushes, which can erase a branch's history. Only the Git host can block a force push, so important branches need protection there.